**Filling an RFC template and finding prior art with a ready-made skill**

To design a system, service or architecture in Claude Cowork, with the team's RFC (design proposal) template filled in and earlier work looked up across the wiki, a prepared skill already exists. It is `/system-design`, part of the Engineering plugin. Some organizations have an admin who manages plugins, so the plugin may not be available to a given user yet. That user can skip the plugin step and ask Claude for the design doc with an ordinary prompt.